A bike shop owner wants the paperwork for a job offer drafted early, although he has not picked a candidate or settled the exact pay. The offer letter in the worked example of the job-post-builder skill, part of Anthropic's Small Business plugin, shows how that gap is treated. It is based on `offer-letter-template.md` and pre-filled where data is available.

In the made-up sample, `[JOB TITLE]` becomes Senior Product Manager. `[ANNUAL SALARY]` holds the range with a note: `USD 160,000–USD 185,000 — confirm exact figure with HR before sending`. The fields `[CANDIDATE FULL NAME]`, `[PROPOSED START DATE]` and `[OFFER EXPIRATION DATE]` are left blank, since the request supplied none of them. An at-will clause and a legal review disclaimer are both included. The plugin does not provide legal or HR advice, so the owner and, where appropriate, a qualified professional should review the letter.